**I'm new to Claude Code plugins. The install just says "not found in marketplace" and gives no suggestion at all. Where do I start?**

Start with the plugin name. When Claude Code prints `Plugin "<name>" not found in marketplace "<marketplace>"` without a hint about refreshing your local copy, the name you typed is the likeliest problem. A marketplace is simply the catalog Claude Code installs plugins from, and you can browse what it lists. In a running Claude Code session, type `/plugin` to open the interactive panel, switch to the **Discover** tab, and copy the name from the list instead of retyping it. Then use that name in the install command:

```text
/plugin install <name>@<marketplace>
```